**Q: When a Vouch pipeline runs, what does the actual work of each step, and how does it know what to do?**

That job belongs to vouch-stage, a subagent in the Vouch plugin that executes one stage of a vouch pipeline. It gets its instructions by reading the stage description from pipeline.md, the file in which a vouch project's stages are described. It then runs whatever the stage requires, which may be an LLM call, a tool invocation or a computation, and writes the result as JSON. vouch-run, the component that executes a pipeline's stages sequentially, spawns vouch-stage for this work.